**A letter to a new teammate about our release-notes helper (Claude API, TypeScript)**

Welcome aboard. Your first task touches the small tool that sends a changelog to Claude, so here is how it fits together.

The SDK was installed with `npm install @anthropic-ai/sdk`. The script imports the default export, `Anthropic`, and builds a client with no arguments. It runs as an ES module, and it reads two files that are located in different ways.

```typescript
import fs from "fs";
import path from "path";
import { fileURLToPath } from "url";
import Anthropic from "@anthropic-ai/sdk";

const client = new Anthropic();

const here = path.dirname(fileURLToPath(import.meta.url));
const role = fs.readFileSync(path.join(here, "role.txt")).toString();
const changelog = fs.readFileSync("./changelog.txt").toString();

const response = await client.messages.create({
  model: "claude-opus-5-6",
  max_tokens: 16000,
  system: role,
  messages: [{ role: "user", content: changelog }],
});

for (const block of response.content) {
  if (block.type === "text") {
    console.log(block.text);
  }
}
```

The file `role.txt` ships next to the script, so its directory is derived from `import.meta.url`. Please don't shorten that line to `path.join(__dirname, ...)`. ES modules define neither `__dirname` nor `__filename`, and the script would stop at runtime with `ReferenceError: __dirname is not defined`.

The changelog is different. It lives in whichever directory the tool is launched from, so `"./changelog.txt"` is passed as a bare relative path and needs no such derivation.

The text from `role.txt` becomes the top-level `system` string, the field that gives Claude its standing role for the conversation. It sits next to `model`, `max_tokens` and `messages`, while the material to work on travels as the user message. The closing loop walks through the blocks in `response.content` and prints `block.text` for those whose `type` is `"text"`.